**One of our analysts splits her time between two programs, and each program is its own organization in Claude for Government. Can I add her to both?**

You can't. A user in Claude for Government never belongs to more than one organization at a time, where an organization is a group of users who share a pool of seats and a set of policies. Your analyst will be a member of one of the two program organizations. Which one she joins is decided by routing rules, the rules that assign each person to an organization. A change to those rules can also move someone who already has an account.